A contractor maintaining a museum's reporting scripts gets a permissions failure and has no admin login to look up what the key is allowed to do. The error body from the Claude Compliance API already has the answer:

```json
{
  "error": {
    "type": "permission_error",
    "message": "Missing required scopes. Got: ['read:compliance_activities'] Needed one of: ['read:compliance_user_data', 'read:org_audit']"
  }
}
```

A 403 Forbidden like this means the key in `x-api-key` is valid but carries no scope (a permission attached to the key) that the endpoint accepts. `Got:` lists the scopes the key carries. `Needed one of:` appears for a read endpoint, which accepts any one of the listed scopes. `Needed:` appears for a delete endpoint and names the scope it requires.

The contractor can compare the lists without opening the Claude Console or claude.ai, then ask an administrator for a key with the missing scope.